A private equity vice president has twenty minutes to review a valuation sheet before a partner meeting and needs to know which formula errors to hunt for. The comps-analysis skill in Anthropic's financial-services repository names four among its common mistakes. The first is mixing market cap and enterprise value in formulas; in the skill, EV/Revenue and EV/EBITDA use enterprise value, while P/E uses market cap. The second is using different time periods for numerator and denominator, such as LTM (last twelve months) against quarterly. The third is hardcoding numbers into formulas instead of using cell references. The fourth is averaging percentages incorrectly, where the median should be used. The vice president can click through each multiple and summary row checking for these four.